"Accept edits" is the name that the Claude Code VS Code extension gave, in version 2.1.335, to the mode previously called "Edit automatically". The new name matches Desktop and the terminal. That release also changed the extension's Windows shortcuts to Alt+Y (focus Claude) and Shift+Alt+Y (new tab), since Windows takes Ctrl+Esc and Ctrl+Shift+Esc.